Which genome an nf-core/sarek run uses, and which tools it runs, are each set on the command line, with no default value listed for either in Anthropic's Bio-Research plugin reference for sarek 3.7.1. The genome is given as a name like `GRCh38` or `GRCh37`. The tools are written as one list separated by commas, for instance `mutect2,strelka,snpeff`. The parameters that carry these values are `--genome` and `--tools`, as in `--genome GRCh38 --tools mutect2,strelka,snpeff`.